Object initializers get shorter when C# code moves from v12 to v13 of the Claude API SDK (API version `2026-10-21`), because a required `Type` that could hold just one value is removed from them.

```csharp
// Before
new BetaManagedAgentsTextBlock
{
    Type = BetaManagedAgentsTextBlockType.Text,
    Text = "Hello Claude!",
};

// After
new BetaManagedAgentsTextBlock { Text = "Hello Claude!" };
```

If exactly one required property is left, it can go straight to a new constructor, as in `new BetaManagedAgentsTextBlock("Hello Claude!")`. If zero are left, the form is that of `new BetaManagedAgentsAlwaysAllowPolicy()`.